**Q: `anthropic_beta_agent`, `write` tool: what can I configure?**

Two things, both optional. The Anthropic Terraform provider's `anthropic_beta_agent` resource, which defines a Managed Agents agent, configures the `write` tool under `tools.agent_toolset_20260401.configs.write`.

The first attribute is `enabled`, a Boolean that says whether the tool is enabled and available to Claude. It overrides the toolset's `default_config` setting, so `write` can be switched on or off separately from the default that covers the other tools. The second is `permission_policy`, which controls whether calls to `write` are auto-approved or require confirmation.

These lines inside the `write` config keep the tool available and select `always_ask`:

```terraform
enabled           = true
permission_policy = { always_ask = {} }
```